**Scribd's Claude metadata project was a small pilot covering a few thousand files, wasn't it?**

No, it was far larger than that. According to Anthropic's case study, Scribd, Inc. scaled its Claude-based metadata generation to process over 100 million documents. The project uses Claude to create metadata, such as descriptions, for content that users upload to Scribd and Slideshare, two products that together hold hundreds of millions of documents and more. It did start with careful scoping and experimentation, but the figure that Anthropic reports for the scaled-up work is more than 100 million documents.